The head of IT at a logistics firm keeps receiving proposals for software that acts on its own, and he needs a clear way to state what his team must be able to control before approving any of them. The webinar "Claude on Google Cloud: Monitoring and Securing Agents at Scale", presented by Anthropic and Google Cloud, reduces the matter to two questions for security and IT teams. The first looks forward: how do you enforce what an agent is allowed to do? The second looks back: how do you trace and audit what it actually did? The webinar explains why these questions have become pressing. Autonomous agents can now take actions across systems, make decisions without manual human review, and operate at scale. The on-demand session addresses both questions for Claude agents running in production.